Reading transcripts from a bakery chain's deployment helper, a developer finds two styles of refusal. Some blocked actions come with a helpful hint for the agent, and others carry only a fixed sentence. He wants to label them correctly in his viewer.

Claude Managed Agents has two kinds of tool denial. The first comes from the client, which answers a paused call with a `user.tool_confirmation`. Its optional `deny_message` is delivered to the agent as the rejected tool result, so the agent can adjust its approach:

```json
{ "type": "user.tool_confirmation", "tool_use_id": "sevt_def456", "result": "deny", "deny_message": "Read .env.example instead" }
```

The second comes from the server under the `auto` permission policy, when it evaluates a call as high-risk. The agent then receives the error result `Permission to use {tool_name} has been denied.` with `is_error: true`, and the client cannot override it.